A developer is moving a hardware troubleshooting bot from the Messages API to Claude Managed Agents (beta, header `managed-agents-2026-04-01`). The bot has a list of 90 vendor sites, some written with a folder after the hostname, and the developer hopes to paste it across.

The field names carry over: Managed Agents uses the same `allowed_domains` and `blocked_domains` fields as domain filtering on the Messages API server tools, set on the `web_search` and `web_fetch` entries of the agent toolset. Two limits differ. Each Managed Agents list is capped at 64 domains, and a domain listed for `web_fetch` cannot include a path. Violations are rejected with a 400 `invalid_request_error`.

To shrink the list, the developer can fold subdomains into their parent, since `example.com` covers `docs.example.com`. For `web_fetch`, an entry such as `example.com/*` becomes `example.com`. A `web_search` domain may keep a path suffix, though plain hostnames are preferred.